**Get Skill Usage: what the response contains**

Get Skill Usage is the Claude API endpoint `GET /v1/organizations/analytics/skills`. It is available to organizations on a Claude Enterprise plan and requires an API key with the `read:analytics` scope. Its response has a `data` field, an array of `AnalyticsSkillActivity` objects. Each object includes the monetary fields `attributed_list_price`, `estimated_overage_spend` and `currency`, the counters `distinct_user_count`, `invocation_count` and `enable_count`, and four per-product objects: `chat_metrics`, `claude_code_metrics`, `cowork_metrics` and `office_metrics`.

```
GET /v1/organizations/analytics/skills?date=2026-07-01
```